Kyna Fong, CEO of Elation Health, described the company's relationship with Anthropic as "a long-term, strategic partnership centered on bringing clinician-focused AI to primary care." Looking ahead, Fong expected the two companies to deepen their collaboration in three areas: evaluation frameworks, domain-specific prompting patterns, and emerging model capabilities that can further reduce primary care burden. Elation Health makes an electronic health record and billing platform that uses Claude.